**What counts as a "remote" browser for the Claude SDK browser toolset, and do my checks still run with one?**

The test is the filesystem. A browser is remote when it doesn't share a filesystem with the process that runs the Python or TypeScript SDK. Three typical cases are a browser in another container, a browser you reach at a DevTools URL, and a browser supplied by a hosted browser service. A second container on your own machine qualifies too.

Three checks in this beta toolset setup keep running in your process with such a browser: the URL policy that you configure for `navigate`, request interception, and `confirm`, the callable that approves or refuses each call before it runs.